**`Plugin <name> has conflicting manifests`**

A Claude Code plugin fails to load with this error:

```text
Plugin <name> has conflicting manifests: both plugin.json and marketplace entry specify components.
```

It occurs when the plugin has its own `plugin.json` while its marketplace entry sets `strict: false` and also declares any of `commands`, `agents`, `skills`, `hooks`, `outputStyles`, or `themes`. There are two fixes, both made in the entry: delete those fields, or set `strict: true`, which makes Claude Code append them to `plugin.json`.